`aws sso login` is one way to prepare local SigV4 authentication for Claude Code on Claude Platform on AWS, the Anthropic-operated Claude API with AWS authentication and billing. Run the AWS CLI login before starting Claude Code, then export the profile name:

```bash
aws sso login --profile my-profile
export AWS_PROFILE=my-profile
```

This example uses an SSO profile, but SSO isn't mandatory. Any method that produces credentials in the standard AWS locations works.